A long-running Claude Code task can be blocked by permission prompts. The recommended way to reduce prompts without skipping permissions entirely is to pre-approve safe commands through `/permissions`. For work inside a sandboxed environment, the Claude Code team also names two flags that avoid the blocks, and that suggestion applies to sandboxed environments specifically. Note that sandboxing starts turned off and that organization policy can disable it. The flags are:

```
--permission-mode=dontAsk
--dangerously-skip-permissions
```